Late on a Friday, the agent containers behind a restaurant menu-costing tool stop working. The worker's error message asks for the environment key, and the on-call developer is one paste away from supplying it.

Supplying it is the wrong fix. In a self-hosted Claude Managed Agents environment, `ANTHROPIC_ENVIRONMENT_KEY` gives access to every session in the environment and does not belong in a container serving a single session. Two things deserve a check instead. The first is the version in the container image: the worker runs on the per-session secret alone with `ant` CLI 1.32.0, Python SDK 1.5.0, TypeScript SDK 0.125.0, Go SDK 1.72.0 or later. The second is `ANTHROPIC_WORK_SECRET`, which should hold `work.secret` from the claimed work item. `ant beta:worker poll --on-work` does not set it for a spawned script. Confirm that it is non-empty without logging it.